# Design note: organization-owned endpoints in third-party Claude for M365 deployments

Some entries in the third-party platform (3P) allowlist for the Claude for M365 Office add-ins aren't fixed hostnames. They are URLs that come from the organization's own configuration. 3P means that users sign in with Microsoft Entra ID and inference goes to an LLM gateway, Amazon Bedrock, Vertex AI, or Microsoft Foundry.

**Gateways appear in three forms.** On the LLM gateway connection path, the organization's gateway URL is the inference entry. Two of the direct paths can also sit behind a gateway or proxy that the organization runs:

| Path | Setting | Hosts not called by connections made while it is set |
| - | - | - |
| Vertex AI direct | `gcp_base_url` | `aiplatform.googleapis.com`, `<region>-aiplatform.googleapis.com` |
| Foundry direct | `azure_base_url` | `<resource>.services.ai.azure.com` |

In both rows, the URL held in the setting has to be allowlisted. Without `azure_base_url`, Foundry direct needs the inference endpoint that carries the Foundry resource's name in place of `<resource>`.

**A Vertex AI gateway doesn't absorb authentication.** With `gcp_base_url` set, Google sign-in still goes to `accounts.google.com` and `oauth2.googleapis.com`, so a design that removes all Google domains leaves sign-in without the hosts it uses.

**Connectors are reached from the user's machine.** The remote MCP servers named in `mcp_servers` are called directly by the add-in's task pane. That creates two requirements. The network must allow each server's URL, and each server must allow CORS (cross-origin requests) for `https://pivot.claude.ai`. Where a server uses OAuth sign-in, its authorization server falls under the same rule.